An event planner is impatient to try out the seating-chart skill he is building with Claude and asks why no trial prompts have been written yet. A skill is a set of reusable instructions for Claude, and the `skill-creator` skill, from the skill-creator plugin in anthropics/claude-plugins-official, puts an "Interview and Research" step first.

In that step Claude proactively asks about edge cases, input/output formats, example files, success criteria and dependencies. It waits to write test prompts until these are ironed out. Claude also checks the available MCPs, which may be useful for searching docs, finding similar skills or looking up best practices. If they are useful, it researches in parallel via subagents when those are available, and otherwise inline. The stated aim is to come prepared with context and reduce the burden on the user.